The `mcp` lists, `CMA_MCP__ALLOWED_HOSTNAMES` and any other settings that were cleared get their hosts back last when self-hosted Claude Managed Agents is rolled back to a release with workload authorization grants (beta). The hosts are those of `wag` vault credentials and authorization servers. Before returning them, set `agent_identity.wag` and replace missing or changed credentials. After a restore, also repeat deletions made since the backup and stop again any agent access that had been stopped.